**Q: My Claude Code hook rejects some prompts, but the rejection notice repeats the whole prompt back to the user. Can I turn that off?**

Yes. When a `UserPromptSubmit` hook (the event that runs on a submitted prompt before Claude processes it) blocks a prompt, the block message by default ends with `Original prompt:` followed by the submitted text. Print JSON with `"suppressOriginalPrompt": true` inside `hookSpecificOutput` to leave it out:

```json
{
  "decision": "block",
  "reason": "Explanation for decision",
  "hookSpecificOutput": {
    "hookEventName": "UserPromptSubmit",
    "suppressOriginalPrompt": true
  }
}
```

The flag works whether the hook blocks with `decision: "block"` or by exiting with code 2. It changes only the message. The prompt can still appear in local files such as the session transcript and your prompt history.